**Q: I've been burned before by a frontend and backend disagreeing about request shapes. How does the Canopy build plan in Anthropic's re:Invent 2025 demo deal with that?**

It places the API contract in one package that both sides use. In the Canopy specification (prompts/canopy/BUILD_PLAN.md in the archived anthropics/riv2025-long-horizon-coding-agent-demo), the shared/ directory holds Zod schemas as the single source of truth for request and response types. Its package.json is described as:

```json
{ "name": "@canopy/shared", "main": "src/index.ts" }
```

The React frontend and the Lambda backend both import from shared/. According to the plan, this arrangement "makes contract mismatch impossible at compile time."